**Working with thousands of tools**

*Our internal catalog has grown to a few thousand tools. I assumed a set that size just isn't workable with Claude. True?*

The Claude API has a tool built for catalogs of that scale: the tool search tool. It lets Claude work with thousands of tools by discovering the ones it needs and loading them on demand. Tool search belongs to the server tools, meaning it runs on Anthropic's infrastructure and you write no handler code for the search itself. Despite the similar name, it has a different job from the web search tool. Web search finds information on the web, whereas tool search finds tools for Claude to load.